**Q: A number in our shared Claude sheet is different from yesterday and nobody remembers touching it. Can I see who did?**

Check the cell history. In Claude Sheets, the beta spreadsheet built into Claude, right-click the cell and select "View history." It shows recent edits to that cell or its row, who made them, and when.

This is separate from Version history, which is what you use to restore an earlier version of the sheet and which also removes edits made after that version. To find out who changed a particular value, "View history" on the cell is the option to use, keeping in mind that it covers recent edits.